An engineer is adding a research assistant to his company's internal wiki. The company's Claude Platform organization already uses zero data retention, and he is about to pick a model by following the general advice to start with Claude Opus 5.6.

One check comes first. Organizations that use zero data retention should review the data retention requirements before choosing Claude Opus 5.6 (`claude-opus-5-6`) or Claude Fable 5.2 (`claude-fable-5-2`). The caution names those two models of the latest lineup.

It matters here because Claude Opus 5.6 is the recommended starting model for most workloads, and Claude Fable 5.2 is the step up for demanding reasoning and long-horizon agentic work. Both are likely candidates for a research assistant. The engineer reads the data retention requirements for these models, and commits to a model ID only after that.